**Unpacking to a scratch folder on a host with a tight umask**

*Question:* Normally I untar releases somewhere temporary and wipe the folder afterward. Our hosts also default to a umask tighter than `022`. Will either habit hurt a Docker Compose upgrade of self-hosted Claude Managed Agents?

*Answer:* Both will. The new stack runs from the directory where you put the new archive, so that directory has to be permanent. A scratch folder that gets wiped would take the stack's files with it. As for the umask, the shell setting that limits the permissions of newly created files: if yours is stricter than `022`, the new stack doesn't start. Change it before you extract the archive:

```bash
umask 022
```

A umask that isn't stricter than `022` needs no change.